The team behind a recipe-publishing site has one editing agent on Claude Platform. For a single holiday batch they want different instructions, and their habit has been to create a near-copy of the agent for every such one-off job. Claude Managed Agents (beta `managed-agents-2026-04-01`) offers a closer fit. An agent's `model`, `system` and `tools` are defined on `POST /v1/agents`, but a session (one run of that agent, started with `POST /v1/sessions`) can override them. The mechanism is the `agent_with_overrides` form of the session's `agent` field.

An override applies to that session only, which matches a one-off batch. The team uses `agent_with_overrides` when starting the holiday session, and ordinary sessions keep referring to the agent in the plain way, such as `"agent": "agent_abc123"`. The agent still has to exist before the session starts.